**The spec says "accuracy is critical." Does that justify a regenerate-and-compare loop?**

*No subagents involved. My app would just ask the Claude Managed Agents homework solver again in a new session and compare results.*

Moving the second pass into your application doesn't change the arithmetic. For a Managed Agent (beta) that solves one problem at a time, every extra pass that checks an answer, votes on it or requests another one multiplies the cost of every answer you serve. A re-check loop, another session and another model call all fall under this, and the advice stands however strongly the spec stresses accuracy.

Two exceptions apply. A check in your code that calls no model is fine. And when the user explicitly requests a checker, build it and state what it adds to the per-answer cost.